The model picker is where a Claude Pro subscriber or standard Team seat holder selects a Fable model during the Claude Fable 5.2 launch week, November 9 through November 16, 2026 at 11:59 pm PT. The offer doesn't change the default model. Fable 5.2, Fable 5.1, and Fable 5 use up usage limits faster than other Claude models, so usage is worth watching in Settings > Usage. Someone who runs out of Fable usage before the week is over can use their Fable limit reset, which gives spent Fable usage back.